A data journalist's tool asked Confluence to convert a page body to another format and received only an ID in return. She needs the converted text and does not want a script that waits forever. The ID is the `asyncId` returned by `POST /rest/api/contentbody/convert/async/{to}`, and she checks on it with a v1 call:

```
GET /rest/api/contentbody/convert/async/{id}
```

The `status` field is one of `WORKING`, `QUEUED`, `RERUNNING`, `COMPLETED` or `FAILED`. When it reads `COMPLETED`, the converted body is in `value`.

The confluence plugin's API reference in Anthropic's claude-tag-plugins repository says to bound the poll loop and to stop on `FAILED`, where the `error` field says why. Her script should cap its attempts and report `error` if the conversion fails. Results are cached for about 5 minutes, so she should read `value` soon after completion.